Idle time bothers the systems administrator at a hotel concierge chatbot vendor. The new staff organization is still waiting to inherit the customer organization's retention setting, so she decides to fill the gap by getting other configuration out of the way.

Three of those tasks would backfire. Her company is getting Enterprise Frontier Safeguards (EFS, in beta) on Claude Platform for its internal organization, the separate organization where staff use Claude, and Legacy zero data retention (Legacy ZDR) is being copied to it. The copy stops if, before Legacy ZDR is on, anyone does one of these:

- sets up EFS in that organization
- sets up a customer-managed key there
- turns off Anthropic Human Review

The order is therefore fixed. She waits until Legacy ZDR is on, and only then sets up EFS in a new workspace of the internal organization.